An investment memo drafted in Claude draws on two kinds of data: the company's own filings and fundamentals, and information about its market and competitors. For SEC filings and fundamental data, the connection to establish is Daloopa. For market intelligence and competitor analysis, it is S&P Global. With both connectors in place, Claude can pull from the platforms, calculate growth rates and margins, and compare performance across competitors. A firm should expect that a license or subscription with each provider may be necessary, and that the workflow relies on Claude Enterprise capabilities.